Kenji works in a monorepo where the occasional pull request touches hundreds of files. He worries about what a single automated risk rating of such a change could cost and wants a ceiling per attempt.

For a custom classifier in Claude Approvals (public beta, Team and Enterprise plans), that ceiling is the `budget` key. A custom classifier is a question about a pull request that a model answers, defined in `.claude/classifiers/<name>/def.yml`. Kenji adds this line to that file:

```yaml
budget: { cost: 5 }
```

The value is in whole US dollars. With no `budget`, the cap is $10, which is also the maximum. Approvals stops the run when its estimated spend reaches the amount, but the bill can be higher. A stopped run makes a condition read `incomplete`, and under $5 a run on a large pull request can stop before it answers.